Zero data retention, abbreviated ZDR, is tracked as an eligibility status for Claude Platform features. For adding system instructions partway through a conversation on `/v1/messages`, that status is eligible, subject to restrictions on Covered Models. The capability holding this status is called mid-conversation system messages, and it consists of placing entries with `role` set to `"system"` inside the Messages API `messages` array.